A plugin skill such as the Marketing plugin's /draft-content is a starting point in Claude Cowork. You can customize it with your own practices and expertise, or save the work you've done as a skill of your own. One prompt covers both:

```
Make what we've done in this task so far into a skill, or edit the /draft-content skill with my feedback.
```

After a few minutes of conversation, the skill runs with your standards from then on.